The release pipeline of a mobile banking-tutorial app creates a workspace for each new product line. The pipeline's platform has an identity provider, and the developer dislikes keeping a stored admin secret there for a job that runs for seconds.

In a Claude Console organization, a token with the `org:admin` scope fits this case. The token is short-lived, acts as a person or a service account, and reaches the whole organization. It suits two callers. An automated job whose platform has an identity provider gets it through Workload Identity Federation, after an admin creates a federation rule that grants the `org:admin` scope. A person at a terminal gets it by signing in with the `ant` CLI and that scope, which requires the admin role. When `org:admin` is its only scope, the token can't call Claude, so the pipeline can't use it to send test messages.